**`x-amz-security-token` in the AWS telemetry update request**

`x-amz-security-token` is the request header that carries the AWS session token in the Claude Platform on AWS curl example for Update a Telemetry Destination (`POST /v1/organizations/telemetry_destinations/{destination_id}`). Its value comes from the `AWS_SESSION_TOKEN` variable:

```bash
-H "x-amz-security-token: $AWS_SESSION_TOKEN"
```

The header accompanies the SigV4 signing options `--aws-sigv4` and `--user`, which handle the region, the service name `aws-external-anthropic`, and the access key pair.